A team has a Claude workspace with a customer-managed encryption key (CMEK) attached and now wants to use a second key instead. The existing workspace can't make that change, because replacing its key isn't possible. The team's path is to create a new workspace for the second key. Attaching that key to the original workspace produces this error:

```text
This workspace already has a different external key attached.
```